**I'm wrapping Claude Code in my own UI and want to offer a "what you might ask next" hint. Can the CLI predict the user's next prompt?**

It can, through `--prompt-suggestions`. With this flag, Claude Code emits a `prompt_suggestion` message containing a predicted next user prompt after each turn that generates one. Three other flags are required: `--print`, `--output-format stream-json`, and `--verbose`.

```bash
claude -p --prompt-suggestions --output-format stream-json --verbose "query"
```

Build your UI so that it handles a missing hint. The message follows only turns that generate a suggestion, and a very short conversation may produce none at all.